**Events handled by `routes/webhook.js`**

`routes/webhook.js`, the webhook handler in the Team Chat chatbot example of the Zoom plugin (anthropics/knowledge-work-plugins), has a case for five Zoom event types:

- `endpoint.url_validation` is the URL check.
- `bot_installed` logs `payload.accountId`.
- `bot_notification` covers a slash command or direct message.
- `interactive_message_actions` covers a button click.
- `app_deauthorized` means the bot was uninstalled, and it logs `payload.accountId`.

Any other event falls to the default branch, which logs it and still answers with HTTP 200.

```javascript
default:
  console.log('Unsupported event:', event);
  return res.status(200).json({ success: true });
```